**One request, not two, to reverse a Claude Tag domain rule**

Reversing a Bundle's domain entry in stages, with the match fields in one call and the allow-or-block change in the next, doesn't satisfy the Claude Tag API. The call that performs the switch is rejected with status `400`, and the response carries no error code to explain it. The direction of the change makes no difference. In this beta API, available only to Claude Enterprise organizations, a single update has to carry the new `action` along with all three of `ports`, `methods`, and `path_patterns`.